To make Claude appear already familiar with a game, a board-game rules helper opens every conversation with a made-up earlier reply from Claude, and attaches the rulebook to that reply. In Messages API terms, the request has a `document` block placed directly in an `assistant` message, the role that holds Claude's side of the conversation.

That trick stops working when the helper moves to Claude API version `2026-10-21`, which is selected with the `anthropic-version` header. This version made any Messages API request with a `document` block directly in an `assistant` message return a 400 error.

Before upgrading, the developer restructures the opening so that no `assistant` message contains a `document` block, and adds a test that scans outgoing requests for that combination. The version is available on Amazon Bedrock only for Claude 4.7 and later models; earlier Bedrock models keep their current API version.